To speed up cloning of a huge repository, Priyanka's script copies from a mirror kept on the same disk. After an upgrade, it stops with this error:

```
fatal: transport 'file' not allowed
```

Her script is the `checkout` hook of a Claude Code self-hosted runner (public beta on Team and Enterprise plans). On v2.1.280 or later, `GIT_ALLOW_PROTOCOL` is `https:http:ssh` in the `checkout` and `post-session` hooks unless the runner's environment sets it. A clone, fetch or push that uses a local path, a `file://` URL or a `git://` URL fails with the message above or with `fatal: transport 'git' not allowed`.

She can switch the hook to an HTTPS, HTTP or SSH remote. Alternatively, she can set `GIT_ALLOW_PROTOCOL` in the runner's environment, which the runner leaves as set. A `git -c` option in the hook doesn't change this variable.